Midway through a long planning session with Claude in Slack, a rail freight company's developer is asked to change the channel's default model. She assumes that the change matters only for future sessions.

The Claude Tag API's `model` setting (`Model` in C# and Go, **Model** in claude.ai) is the default model for running sessions as well as new ones, so the session in progress is covered too. The API is a beta for Claude Enterprise organizations only. The setting takes a model ID or a model line such as `opus`, up to 128 characters, and the organization must be able to use that value with Claude Tag.

```json
{"settings": {"model": "opus"}}
```

If the channel, its workspace and the organization's Slack defaults all leave it unset, the value is `null` and the product's default model is used.